Where an Amazon Bedrock memory store keeps its agent memories is fixed at creation. If a Terraform configuration later specifies a different location, the resource is destroyed and re-created rather than updated in place. When no choice is given, or the choice is null, the meaning is `{"type": "managed"}`. The Anthropic Terraform provider exposes this setting as the optional `backend` argument on `anthropic_beta_bedrock_memory_store`, whose nested schema has one required attribute, `managed`.